Three to five comparable trials, each listed with NCT number, title, sponsor, design, N and key results from Step 1 research, let a draft protocol show what earlier studies taught and how the new one differs. Just before that, Claude argues why the intervention should work, what evidence supports it, what is new (indication, dose or regimen, population) and why an RCT or single-arm design, comparator and duration were picked. These are Background subsections D and E in the clinical-trial-protocol skill of anthropics/healthcare.